Should a saved note go back to Claude as raw text, or with some framing? A developer at a bicycle-rental company faces that question when her support bot asks to open the service guidelines it keeps between conversations.

She is using the Claude API memory tool, available on all Claude 4 and later models, where the application runs each file operation and writes the reply. In Anthropic's example, a `view` command on a file is answered with a `tool_result` that opens with a sentence naming the path. The file's lines follow, each prefixed by its line number and a tab:

```json
{
  "type": "tool_result",
  "tool_use_id": "toolu_01D5E6F7G8H9I0J1K2L3M4N5",
  "content": "Here's the content of /memories/customer_service_guidelines.xml with line numbers:\n     1\t<guidelines>\n     2\t<addressing_customers>\n     3\t- Always address customers by their first name\n     4\t- Use empathetic language\n..."
}
```

The `tool_use_id` matches the `id` of Claude's `tool_use` block.